If a routine should draw on recent online information, such as physical therapy best practices and current exercise guidance, Claude needs the ability to browse, and the optional Web Search setting provides it. Getting the finished routine into Apple Notes depends on something that cannot be skipped: the "Read and Write Apple Notes" desktop extension must be connected in the Claude desktop app on a Mac. Whatever Claude finds online is no substitute for advice from a healthcare provider.